**CVP Defense Access: are applications open, and can we apply without data retention?**

Applications of one kind are open, but you cannot go without data retention. Anthropic's Cyber Verification Program, abbreviated CVP, is accepting constrained product applications for Defense Access. The condition attached to that announcement is stated flatly: "Data retention is required." A team preparing a constrained product application for Defense Access under the Cyber Verification Program should plan on data retention being part of the arrangement.